**Q: I tried putting my `mem_...` ID into the Bedrock redact URL for a memory version. Isn't that the right ID?**

No, a `mem_...` value identifies the memory, and the redact route needs the ID of a version. The beta Redact a Memory Version endpoint of the Claude API on Amazon Bedrock takes two path parameters, both strings. The first, `memory_store_id`, is the ID of the memory store holding the version and has the form `memstore_...`. The second, `memory_version_id`, is the ID of the version you want redacted and has the form `memver_...`. A filled-in path looks like this:

```
POST /anthropic/v1/memory_stores/memstore_01Wf3kQ8tZxB2mVr7HcJ4aNd/memory_versions/memver_011CZkZBJq5dWxk9fVLNcPht/redact
```

On a memory version object, the `memver_...` value is in `id`, while the `mem_...` value is in `memory_id`.